To read a header such as `retry-after` from a Claude API error response, Java code takes it from the thrown exception. The expression `e.headers().values("retry-after")` produces a list of that header's values. For it to work in the Anthropic Java SDK, `e` is caught as `AnthropicServiceException`, the shared superclass of the exceptions that represent error responses.

```java
try {
    Message message = client.messages().create(params);
} catch (AnthropicServiceException e) {
    System.out.println(e.headers().values("retry-after"));
}
```